Output from the Claude Messages API should be considered cut short when the model's context window has filled, and likewise when the API ended the request at or before its server timeout. A full window is reported as `stop_reason: "model_context_window_exceeded"`. The timeout case concerns requests that enable Resumable Messages, the beta feature for turns spanning several requests, and is reported by the beta value `server_timeout`. To decide whether to resume such a turn, check that the type of `stop_details.resumption` is `available`. With Resumable Messages on, the context-window case also uses that feature's steps.